**Can someone walk me through setting Claude Desktop up for Bedrock Mantle and getting it out to Macs and PCs?**

For Claude Desktop on 3P (third-party inference), you build the Amazon Bedrock Mantle configuration once and export it:

1. On an evaluation device, open **Developer > Configure Third-Party Inference…**.
2. In the **Connection** section, set **Inference provider** to **Bedrock Mantle**.
3. Complete the connection fields in the credentials card.
4. Under **Models**, add at least one **Model list** entry. This step is required, because Mantle offers no model discovery.
5. Click **Export**. You get a `.mobileconfig` file for macOS or a `.reg` file for Windows.

Deploy the exported file to your devices with your MDM (device management) tool.